**Designing storage for an Access Transparency verifier. What state has to live on my side between runs?**

Keep the checkpoints you are served. A checkpoint is the signed statement that commits to every entry in your organization's transparency log (beta) up to a given tree size, and the Compliance API never serves historical ones. If you discard a checkpoint, you cannot request it again once the log has moved on.

On a later run, read the tree size from the checkpoint you kept and send it as `from`:

```
GET /v1/compliance/transparency_log/consistency?from={size}
```

The reply is a consistency proof, the evidence that the latest published checkpoint extends the one you hold. The proof always runs to that latest checkpoint, which comes back in the response's `checkpoint` field for you to keep as well.